**Confirming work is complete before the agent ends**

To check that Claude Code's main agent has finished its task at the moment it considers stopping, the hook-development skill in plugin-dev shows a prompt covering tests, the build and open questions:

```json
{
  "type": "prompt",
  "prompt": "Verify task completion: tests run, build succeeded, questions answered. Return 'approve' to stop or 'block' with reason to continue."
}
```

The decision comes back in the fields `decision`, `reason` and `systemMessage`, and the first of these holds either "approve" or "block". The event behind this completeness check is Stop.